After letting Claude look through her messages, emails, documents and meetings, a museum curator worries about getting one undifferentiated pile of names, some solid and some half-understood. The `start` skill in Anthropic's productivity plugin sorts the pile. When a user chooses its optional comprehensive scan, Claude builds a braindump of the people, projects and terms found and presents the findings grouped by confidence.

There are three groups, each with its own handling. "Ready to add" holds high-confidence findings, which Claude offers to add directly. "Needs clarification" holds items that Claude asks the user about. "Low frequency / unclear" holds items that are noted for later. The curator can therefore accept the confident entries, answer questions on the middle group, and leave the rare or unclear terms for another time.